When you fetch a stored profile from the Claude API, the response is a `UserProfile` object describing an entity your platform serves, such as an end-user or a company you resell Claude access to. A request for it may carry an `anthropic-version` header, an `anthropic-workspace-id` header, or both; each takes a string value and neither is required. These are the two optional headers of the Get User Profile endpoint, `GET /v1/user_profiles/{user_profile_id}`.